**Q: Skill security scan results: are they in the Compliance API, and is the outcome simply pass or fail?**

They are there, and the outcome has five possible values. The `claude_skill_security_scan_completed` activity in `GET /v1/compliance/activities` records that a security scan of a skill completed and produced a verdict. Its required `verdict` is `"pass"`, `"warn"`, `"fail"`, `"unknown"` or `"unspecified"`, so a two-way check is not enough. A required `scan_id` string is also included. The optional, nullable `skill_id`, `skill_name` and `skill_version` describe the skill that was scanned. If the skill works as a plugin, look for `claude_plugin_security_scan_completed`, which is recorded instead.

```
GET /v1/compliance/activities?activity_types[]=claude_skill_security_scan_completed
```